A C# file that creates an environment and an agent for Claude Managed Agents (beta) imports two namespaces, and one that also starts a session imports a third. The pattern is that a resource's types share the resource's name. Calls on `client.Beta.Vaults` therefore pair with `Anthropic.Models.Beta.Vaults`, and calls on `client.Beta.Sessions` pair with `Anthropic.Models.Beta.Sessions`. Check the SDK repository for exact type names instead of inferring them. The environment and agent setup begins with these directives:

```csharp
using Anthropic.Models.Beta.Agents;
using Anthropic.Models.Beta.Environments;
```